**Building a GitHub assistant agent in Python**

To give an agent both built-in tools and the tools of a GitHub Model Context Protocol (MCP) server, declare the server by name and URL, then list two toolsets: `agent_toolset_20260401` and an `mcp_toolset` naming that server. Credentials stay out of this step and come from a vault when a session starts. In the Python SDK for the Claude Managed Agents beta, the method that takes these arguments is `client.beta.agents.create`, shown with `claude-opus-5-6`:

```python
agent = client.beta.agents.create(
    name="GitHub Assistant",
    model="claude-opus-5-6",
    mcp_servers=[{"type": "url", "name": "github", "url": "https://api.githubcopilot.com/mcp/"}],
    tools=[
        {"type": "agent_toolset_20260401"},
        {"type": "mcp_toolset", "mcp_server_name": "github"},
    ],
)
```